**`invalid_request` on revocation has two distinct meanings**

`invalid_request` from the Claude Platform OAuth (beta) revocation endpoint is either a parameter problem or a size problem. Parameter problems include a malformed ID, a credential placed in the URL query string, and sending zero or several of `token`, `connection_id`, and `user_profile_id`. The size problem arises when a user profile has too many connections for a single request. Some of them might already have ended by then, so finish the job with a separate call for each remaining `connection_id`.